Requests from a Claude Code background session fail when the session doesn't get the address of the LLM gateway that `ANTHROPIC_BASE_URL` was set to. The trigger is dispatching, waking or restarting the session from a different folder than the one Claude Code names in its message. Versions before v2.1.302 reported this as a sign-in problem like `Not logged in · Please run /login`, with no folder given. From v2.1.302 it's reported as "No LLM gateway", and while you're attached, the notice under the prompt reads:

```text
No LLM gateway: opened from another folder · respawn from ~/project
```